`quora-ads-conversion-measurement` is the measurement skill in Quora Ads Optimizer, a plugin that Automations.app offers in the Claude marketplace. It reviews how conversions are measured through Quora Pixel and CAPI. The review also takes in event mapping, deduplication, consent and conversion attribution for Quora Ads.